"Restricted Agent" is an example Claude Managed Agents agent, on `claude-opus-5-6`, created over raw HTTP with cURL. Its `agent_toolset_20260401` entry enables the built-in tools by default, sets the `auto` permission policy, and disables `bash`, `web_fetch` and `web_search`. The `HEADERS` array supplies the content type, API key, API version and beta header. Under `auto` a call can pause for approval; unwatched runs answer `deny`, never `allow` to everything.

```bash
HEADERS=(
  -H "Content-Type: application/json"
  -H "x-api-key: $ANTHROPIC_API_KEY"
  -H "anthropic-version: 2026-10-21"
  -H "anthropic-beta: managed-agents-2026-04-01"
)

curl -X POST https://api.anthropic.com/v1/agents \
  "${HEADERS[@]}" \
  -d '{
    "name": "Restricted Agent",
    "model": "claude-opus-5-6",
    "tools": [
      {
        "type": "agent_toolset_20260401",
        "default_config": { "enabled": true, "permission_policy": { "type": "auto" } },
        "configs": [
          { "name": "bash", "enabled": false },
          { "name": "web_fetch", "enabled": false },
          { "name": "web_search", "enabled": false }
        ]
      }
    ]
  }'
```